**I assumed a newer model can always read an older model's reasoning. So in-flight Claude Opus 5.6 sessions can just cut over to Claude Fable 5.2?**

That assumption fails for this pair. Claude Fable 5.2 can't read thinking blocks produced by Claude Opus 5.6. Nothing alerts you through an error: the API drops the blocks, and the conversation continues on `claude-fable-5-2` without that reasoning. Any session that depends on its earlier reasoning should finish on `claude-opus-5-6`.

The reverse move is safe. A conversation that switches from Claude Fable 5.2 to Claude Opus 5.6 keeps its reasoning. Don't carry over the Claude Opus 5.5 rule either, since Fable 5.2 does read Opus 5.5's thinking blocks.